Ingrid is an IT administrator for a chain of coworking spaces. She would like her team's admin tool to manage the room presets they keep in Zoom for conference equipment: browse them, open one, make new ones, change them and discard old ones.

Zoom's Conference Room Connector (CRC) calls these room templates. In the granular scopes reference of the Zoom plugin, found in Anthropic's knowledge-work-plugins repository, each Room Template endpoint has a granular OAuth scope, its permission string. Opening one template uses `crc:read:rooms_template`, and browsing the list uses `crc:read:list_rooms_templates`. Making one uses `crc:write:rooms_template`, changing it uses `crc:update:rooms_template`, and discarding it uses `crc:delete:rooms_template`.

All five end in `:admin` or `:master`, as in `crc:update:rooms_template:admin`. The spelling matters when Ingrid copies them: the resource is `rooms_template` with a plural "rooms", and the list scope is `list_rooms_templates`.